An instructor preparing a workshop on building a lost-and-found assistant for a train station expects a room of mixed laptops: Macs, Linux machines and a few running Windows. Everyone needs `ant`, the Claude Platform CLI, before calling the Claude API.

There are three install routes. The script covers macOS, Linux and WSL (Windows Subsystem for Linux):

```bash
curl -fsSL https://platform.claude.com/install/ant.sh | sh
```

Mac users can choose Homebrew:

```bash
brew install anthropics/tap/ant
```

The third route builds from source with `go install`, which requires Go 1.26.11 or later.

Windows attendees can open WSL and run the curl script there. The instructor adds a warning to their handout: after signing in with the CLI inside WSL, run the code inside WSL too, so that it finds the sign-in. A program started outside WSL won't find it.